Splitting plugin marketplace entries between two spellings of the same key in one Claude Code settings file leaves some of them unread, because only the canonical key's value is used and the alias is disregarded. A related surprise is finding the key renamed after Claude Code has updated the file, which it may do by changing the alias to the canonical name. The alias in that rewrite is `additionalMarketplaces`, recognized from v2.1.232, and the canonical key is `extraKnownMarketplaces`.